**What's a "Covered Model"? I saw the label next to Claude Fable 5.2 and wonder if it can make requests fail.**

It can, depending on your organization's retention setting. Claude Fable 5.2 and Claude Fable 5.1 are Covered Models, and both require 30-day data retention. An organization configured for zero data retention (ZDR) gets `400 invalid_request_error` when it calls either one.

Switching to the older release doesn't avoid the error, because ZDR organizations receive the same 400 from Claude Fable 5. For Claude Fable 5.1, ZDR is possible only if Anthropic expressly authorizes it. The cause is the organization's setting, so a well-formed request to `claude-fable-5`, `claude-fable-5-1` or `claude-fable-5-2` still fails for a ZDR organization that lacks such authorization.